Intuit Credit Karma, a plugin in the Claude marketplace, shows users how they are rated on each of the key factors that affect their credit score, such as payment history and credit utilization. This is how the plugin's listing describes it, and the listing gives the aim of these ratings as helping users "take action toward improving your credit."